**Q: I'm new to protocol writing. If a participant has side effects, does Anthropic's clinical-trial-protocol skill say how to lay out their treatment, and whether the drug can be tried again afterwards?**

It covers both in Section 6.2, Dose Modifications, which is generated when the intervention requires dose modifications. The skill (anthropics/healthcare repository) tells Claude to organize supportive care by toxicity type. Hematologic care covers indications for the growth factor G-CSF and transfusion thresholds. Gastrointestinal care covers antiemetics, antidiarrheals and nutritional support. Immune-related care, for immunotherapy, covers corticosteroid protocols and additional immunosuppression, while organ-specific toxicities get targeted management strategies. Giving the drug again is called re-challenge. The skill asks for the criteria for re-challenging after toxicity resolves and for the conditions in which re-challenge is contraindicated.